**About 30% more tokens for identical text**

Send the same text to Claude Haiku 4.5 and then to Claude Opus 5 or Claude Sonnet 5, and the latter two will count roughly 30% more tokens, the text pieces that API calls are billed by. The gap traces to how each model divides text up. Haiku 4.5 relies on the previous tokenizer, whereas Opus 5 and Sonnet 5 share a newer tokenizer that yields approximately 30% more tokens from unchanged input.